**Customs forms that must import cleanly**

A small importer's tool turns supplier emails into shipment records, and the import step rejects any record with a misplaced field. So far the developer has added ever sterner wording to the prompt, ending in capital letters, and the occasional record is still rejected.

Structured Outputs in the Claude API is the feature for this, since it provides schema enforcement. The developer requests it through `output_config.format`, a request setting, and no longer depends on wording alone to describe the record's shape.

Enforcement involves a grammar, and that grammar is compiled and cached. A developer who keeps several record layouts, or revises one often, should read how compilation and caching work before settling the design. Usage of `output_config.format`, enforcement and the grammar's handling are covered in the Structured Outputs documentation on platform.claude.com.